With a workspace API key, the credential is the whole story. Anthropic also offers an arrangement in which a named identity exists on its own and credentials act as it, whether a dedicated key or a federated token from Workload Identity Federation. Because Claude API workloads then authenticate under a name, you can more easily audit which of them acted as which identity. This identity is the service account (`svac_...`), and unlike a human user it has no email, password, or Console login.